**`Accumulate` or `LastMessage()`: which do I want?**

*I keep seeing both in Go code for Claude and can't tell when each applies. I only need the finished message.*

Pick according to how you stream. With a plain stream from `client.Messages.NewStreaming`, the Claude API Go SDK leaves assembly to you, so you call `message.Accumulate` for each event:

```go
message := anthropic.Message{}
for stream.Next() {
    if err := message.Accumulate(stream.Current()); err != nil {
        log.Fatal(err)
    }
}
if err := stream.Err(); err != nil {
    log.Fatal(err)
}
```

With the beta streaming tool runner, `client.Beta.Messages.NewToolRunnerStreaming`, messages are built for you. Finish iterating over `runner.AllStreaming(ctx)`, then ask for the last one:

```go
message := runner.LastMessage()
```